The outbound proxy at an architecture firm asks every client for a username and password. An engineer wiring Claude to the firm's project-tracking tools plans to do what he does for his scripts and embed the login in the proxy URL.

For an MCP tunnel in Claude Enterprise deployed with Helm, credentials should stay out of that address. The forward proxy's address is passed in the `HTTPS_PROXY` environment variable through `values.yaml`, and it ends up stored in two places: the pod spec and the Helm history. A password in the URL would be stored there with it.

When the forward proxy requires credentials, the preferred fix is a rule on that proxy that lets the tunnel stack through without them. The engineer asks the network team for the rule and keeps the value plain, such as `http://proxy.example.corp:3128`.